A Claude Console account gives immediate access to the Claude model family via API. Creating one is all it takes, and there is no need to contact Anthropic first. This holds for researchers interested in Anthropic's AI for Science Program, which awards free API credits for scientific work: acceptance into the program is not a condition for using the API. The program concerns free credits, while the Console account is what opens access to the models.